`claude_duet_proactive_usage_credits_enabled` is an update type in the Claude Compliance API, found in the `updates` array of a `ClaudeOrganizationSettingsUpdated` activity from `GET /v1/compliance/activities`. It records a change to the setting that lets Claude Duet's scheduled morning briefs and check-ins use usage credits when a member is at a usage limit. Values are optional, nullable booleans. A null `previous_value` means the setting had not been set for the organization, so the organization's default applied.